**`jti_reused` signals a replayed assertion**

`jti_reused` appears as a reason in the Claude Console's authentication history for Workload Identity Federation. It marks an attempt to exchange the same JWT (the assertion) again when that JWT carries a `jti` claim, which allows only one exchange. Two patterns commonly produce it: a retry loop that resends the token, and a refresh that rereads a token that hasn't rotated. The first exchange goes through and the second is denied. Minting a fresh assertion for each exchange resolves it.